A custom skill in Claude Cowork, such as `/cost-anomalies`, can be shared with teammates. That skill is built from your cloud cost analysis and knows your tag scheme, your threshold, and the spikes you have already accepted. Once it is shared, any infra engineer can run the same analysis mid-month when something looks off.